**Q: How do I switch off the web search and fetch tools on a Claude Managed Agent in PHP?**

Each web tool has its own config class. Build both with `enabled: false` and list them in the `configs` array of the agent toolset, which then goes in the agent's `tools`. The classes are in `Anthropic\Beta\Agents`, and this form needs PHP SDK 1.0.0 or later.

```php
use Anthropic\Beta\Agents\BetaManagedAgentsAgentToolset20260401Params;
use Anthropic\Beta\Agents\BetaManagedAgentsWebFetchToolConfigParams;
use Anthropic\Beta\Agents\BetaManagedAgentsWebSearchToolConfigParams;

$toolset = BetaManagedAgentsAgentToolset20260401Params::with(
    configs: [
        BetaManagedAgentsWebFetchToolConfigParams::with(enabled: false),
        BetaManagedAgentsWebSearchToolConfigParams::with(enabled: false),
    ],
);
```

The first entry disables `web_fetch` and the second disables `web_search`. Pass `tools: [$toolset]` to `$client->beta->agents->create()`. Flip either value to true only when the agent's job, as described, needs the web.